How a team manages access decides how Claude Code should authenticate to Claude Platform on AWS. A team that would rather not manage federated AWS credentials can generate a long-lived secret in the AWS Console, called a workspace API key. A team that wants requests to come from an IAM principal can let Claude Code draw on the standard AWS credential chain, the method known as AWS credentials with SigV4. Claude Code supports these two methods for this provider.